A recipe-planning app in Ruby compares an error's type to the string `"rate_limit_error"` and never gets a match. It also counts slow requests and broken connections as the same thing. Both problems come down to how the Anthropic Ruby SDK represents Claude API failures.

The error's `type` and `error_code` (a value naming one specific cause) are symbols, so compare them with symbols.

The broad classes live in `Anthropic::Errors`. `APIStatusError` covers every error response and error events in a stream. `APITimeoutError` means a client timeout, where the SDK stopped waiting. `APIConnectionError` covers every connection failure, including client timeouts and connections that drop in mid-stream. `APIError` catches all of them.

To count timeouts separately, rescue `APITimeoutError` before `APIConnectionError`, since a class also catches its subclasses. `APIError` goes last as the fallback.